**Which key name limits the built-in browser on older Claude Desktop versions**

If a host list has no effect on the built-in browser in Claude Desktop on third-party (3P), the key's name may be the cause. Versions before 19.28495.0 ignore `allowedEgressHosts`, so the browser isn't limited to the hosts that the administrator listed there. The same list works on those versions when it's written under the key's previous name, which is also the name to use on a Claude apps gateway. That name is `coworkEgressAllowedHosts`.